Oksana demos her garden-pest app at a developer meetup. Each answer about aphids or slugs appears beside the exact sentence from her growing guide that supports it. Someone in the audience asks whether that technique could also be used in a workload that runs under zero data retention (ZDR).

Her app relies on citations, the Claude Platform feature that returns the passages of a supplied document behind each claim in Claude's response. She turns it on by adding `"citations": {"enabled": True}` to a `document` block in a Messages API request made with the Python SDK.

The answer is yes, with a qualifier. Citations are eligible for zero data retention, and restrictions apply to the models designated as Covered Models. Anyone pairing citations with ZDR should therefore check whether the chosen model is a Covered Model. The eligibility is stated for the `/v1/messages` endpoint.